**Q: A colleague insists HIPAA readiness exists only on the first-party Claude API, never through AWS or Google Cloud. True?**

Your colleague is mistaken. HIPAA readiness, the Anthropic arrangement under which data can be retained with safeguards that protect protected health information (PHI), is also available on Claude Platform on AWS and on Claude Models on Google Cloud (Anthropic managed).

Each of those platforms has its own documented HIPAA readiness requirements. An organization that handles PHI should check the requirements for the specific platform it uses, not assume that one set covers both.

Amazon Bedrock and Claude Models on Google Cloud (Google managed) are a different case. The cloud provider processes the data there, so its own compliance policies describe the equivalent controls.